A request such as "Build me a 4-day split to get jacked this summer in Hevy" asks Claude to design a training program and place it in a gym workout tracking app. Having routines and programs built by Claude and saved straight into a user's account is one of the uses described for the Hevy plugin, which is found in the Claude marketplace at claude.com/marketplace/plugins/hevy.